Reading secrets from Google Cloud Secret Manager and attaching Google Cloud tokens to sessions' requests both require the proxy to have an account on Google Cloud. If the secrets file of your self-hosted Agent Proxy for Claude Code does either one, set up a Google Cloud identity for it; if it does neither, none is needed. Use a service account for this purpose and keep personal sign-ins away from it. Lookup of the account follows the same approach as Application Default Credentials.